Zero data retention (ZDR) and misuse detection come as a pair in one Claude Platform offering. Customers who are eligible get the privacy that ZDR provides along with what Anthropic calls state-of-the-art safeguards for detecting misuse. The name of this offering is Enterprise Frontier Safeguards, and Anthropic lists it under controls and safeguards for customer data.